# How to read a Bundle Target with Terraform

These steps configure `anthropic_beta_claude_tag_bundle_target`, a data source in the public beta Anthropic Terraform provider (`anthropics/anthropic`). A Bundle Target is the attachment of a Bundle to a Slack channel or workspace.

**1. Find the Bundle's identifier.** It begins with `capp_` and goes in `bundle_id`, a required String.

**2. Find the Bundle Target's identifier.** Attach Bundle returns it, and so does List Bundle Targets. It begins with `btgt_` and goes in `target_id`, the other required String. Do not put a channel or workspace identifier here, because the Bundle Target's identifier is never either of those.

**3. Write the data block.** The values below are placeholders that show only the prefixes.

```hcl
data "anthropic_beta_claude_tag_bundle_target" "example" {
  bundle_id = "capp_..."
  target_id = "btgt_..."
}
```

**4. Decide whether extra beta values are needed.** The block above leaves out `betas`, the only optional argument. The data source still sends `experimental-claude-tag-2026-10-21` in the `anthropic-beta` header, since that value always goes out. Setting `betas`, a List of String, adds values to the header on top of that fixed value and the provider's own `betas`.

**5. Reference the result.** The read-only `id` attribute also holds the Bundle Target's `btgt_` identifier:

```hcl
output "bundle_target_id" {
  value = data.anthropic_beta_claude_tag_bundle_target.example.id
}
```